To trace who gained or lost access to an artifact, the publish activity (`claude_artifact_published`) in the Claude Compliance API is the wrong filter, since access changes get a separate record. Views of an artifact have their own type too, `claude_artifact_viewed`. For access changes, query the activity feed for `claude_artifact_sharing_updated`:

```
GET /v1/compliance/activities?activity_types[]=claude_artifact_sharing_updated
```